The file `commands/maker-setup.md`, which defines the `/maker-setup` slash command of the cwc-makers plugin in anthropics/claude-plugins-official, opens with frontmatter, a block of fields between two `---` lines. It holds two fields, a `description` and `disable-model-invocation`, and the second is set to `true`:

```
---
description: Onboard a Code-with-Claude Makers Cardputer — fetch the build-with-claude repo, flash firmware, and install the Claude Buddy apps.
disable-model-invocation: true
---
```

The numbered onboarding steps for the Cardputer-Adv follow this block.